**`syncClaudeAiPlugins`**

`syncClaudeAiPlugins` is a Claude Code setting that an administrator uses in managed settings to stop plugins from members' claude.ai accounts from loading in terminal sessions. It addresses one particular origin of plugins, the member's claude.ai account. Other plugin controls in managed settings handle different concerns, such as allowlisting or blocklisting marketplace sources, force-enabling plugins and limiting hooks.